A design engineer mentions during setup that her team models parts in Autodesk Fusion. She asks whether the assistant can link to it, and whether checking the link will start pulling in business records.

The Claude for Manufacturing plugin supports four connectors: Microsoft 365, Oracle NetSuite, Infor M3 and Autodesk Fusion. When a user names one of these in the Systems step, the `onboarding` skill has Claude test it right then. The test establishes what is live and what is not, and what the connector actually returns for this account. The skill calls it "a reachability and shape check, not a data pull", and instructs Claude not to pull business data during this step. If her connector turns out not to be live, Claude is to quote its row in the setup-steps table word for word.